A developer who has just read an Access Transparency event from the Activity Feed already holds what is needed to ask for proof that the event was logged. Searching the beta transparency log by activity ID is impossible, so the request uses the event's numeric place in the log. The feed supplies that place in the event's `transparency_log_leaf_index` field. Substitute it for `{index}` in the Compliance API call below to receive the inclusion proof.

```text
GET /v1/compliance/transparency_log/inclusion?leaf_index={index}
```